**We use our own server certificate with a Claude Enterprise MCP tunnel and created a new CA last month. For the fingerprint check, I take the latest `ca.crt`, yes?**

Only if that certificate authority (CA) signed the `tls.crt` currently deployed on the install. The file you need is the `ca.crt` of the signing CA, which might not be your newest. Fingerprint the wrong file and you could mistake a CA in use for an unused one, and revoking it makes requests on that install fail immediately. From the directory holding the correct file, run:

```bash
openssl x509 -in ca.crt -noout -fingerprint -sha256 | cut -d= -f2 | tr -d : | tr A-F a-f
```

Before release 3.0.0, ask your Anthropic account team for the fingerprint.